In Anthropic's Claude for Financial Advisors plugin, the alts-brief skill gives fund performance metrics their own table, separate from the position table. It has one row per fund and a column each for IRR, TVPI, DPI and RVPI. A line above it says that these are figures the platform computed itself, as of the report date, and whether they are net or gross. When no fund has any of the four, the table is omitted, and each fund's line under the position table names all four with the missing-data marker and the platform's reason.